Transient Compliance API failures, namely 502, 503, 504, 529, and any 500 without `x-should-retry: false`, share one retry pattern. Four groups of 503 fall outside it. Security posture may return 503 again and again for a single organization. A few local session 503s stem from an organization's settings or encryption key, not from load. The remaining two are identified by `error.details.error_code`: `organization_data_location_unknown`, and `deletion_not_run` when accompanied by `x-should-retry: false`. For the transient cases, the pattern is exponential backoff, beginning with a 1-second wait that doubles until it reaches 60 seconds.